**Q: I'm new to administering Claude Code. What do the entries in the MCP allow and deny lists look like, and can I use wildcards?**

`allowedMcpServers` and `deniedMcpServers` are lists of objects, and each object has a single key that identifies servers in one of three ways:

- `serverUrl` matches a remote server URL, exactly or with `*` wildcards. Use it for HTTP and SSE servers.
- `serverCommand` matches the exact command and arguments that start a stdio server.
- `serverName` matches the user-assigned label exactly, for either type. Wildcards aren't expanded.

```json
{
  "allowedMcpServers": [
    { "serverUrl": "https://mcp.example.com/*" },
    { "serverCommand": ["npx", "-y", "@modelcontextprotocol/server-filesystem", "."] }
  ]
}
```

A user can give a server any label, so `serverName` isn't a security control. Use URL and command entries to limit what runs.